The product owner of a meal-kit assistant knows that only some customers mention allergies. Her team places rarely used instructions in on-demand modules, and she asks whether allergies should go there too.

Anthropic's guide to commerce agents (September 2, 2026) says they should not. The guide normally decides between the system prompt and a skill by how often the agent needs the instructions, but critical instructions always go in the system prompt. It lists safety and legal rules, brand constraints, and key user facts such as allergies.

Product search lives in the prompt as well, for the frequency reason: nearly every session touches it, and loading a skill costs a model turn. Skills carry the long tail of features. Her system prompt should therefore hold allergies, brand constraints, safety and legal rules, and product search.